**Needing a former shared project's instructions in every conversation**

Some teams want the instructions from an old shared project present each time they talk to Claude, whatever the task. In Claude Desktop for Claude for Government, the option for that case is a personal copy of the project, kept by each team member. A skill would not meet the need, because it comes into play only on a matching task or when someone selects it.